**The Testing status and links to the app owner's organization**

**Testing** is the only app status under which a user profile linked to the organization that owns the OAuth app works in Claude Platform OAuth linked billing (beta). Outside that status, the link no longer serves for billing. An organization that Anthropic has limited to billing customers, and that therefore can't pay for Claude API requests itself, gets `403 linked_billing_required` when a request names such a profile. The fix is to bill a customer's profile in its place.